A nonconformance report (NCR), as the NCR contract of Anthropic's claude-for-manufacturing plugin defines it, is the formal record that something did not meet its requirement. The contract says the report exists to answer four questions. It must state what was found, against which requirement, how many parts are affected, and where those parts physically are. The last question is containment, which the contract describes as five different places calling for five different actions at five different urgencies.